Each row of a content calendar becomes its own HubSpot API call when Claude stages social posts. The call names the campaign in `campaignId` and the social account in `channelId`, puts the approved caption in `content.body`, sets the send time in `scheduledAt`, lists media in `attachments` (each with a `url`), and includes a `status`. That request goes to this endpoint:

```
POST /marketing/v3/social/posts
```

The pattern comes from the HubSpot staging reference in canva-creator, a skill of Anthropic's small-business plugin.